Most detailed documents about Claude models are titled after one or two named models, such as Claude Opus 4.7. Three are organized by generation number instead. For the Claude 2 models, that document is at https://www.anthropic.com/claude-2-model-card, and for the Claude 3 models it is at https://www.anthropic.com/claude-3-model-card; these are the Claude 2 Model Card and the Claude 3 Model Card. The third, at https://www.anthropic.com/claude-4-system-card, uses a different term in its title: Claude 4 System Card.